Add RBAC Group Member, the Claude API endpoint that adds a User to an RBAC Group for Claude Enterprise organizations only, has three specific error codes. `rbac_group_grants_owner_access` comes with HTTP status 400, `rbac_group_owner_access_unconfirmed` also comes with HTTP status 400, and `sandbox_egress_restricted` comes with HTTP status 403. Each code is the value of `error.details.error_code` in the response body. The general HTTP errors are possible too.